**`resumption-2026-10-08` and `resumption` in the Message Batches API**

The `resumption-2026-10-08` beta header and the `resumption` parameter together turn on Resumable Messages for Claude batch requests, letting a paused turn continue in a later batch. The header goes on the call that creates each batch, and SDK users call the beta batch methods. The parameter is set per request, inside the `params` of every request that might need resuming:

```json
"resumption": {"type": "enabled"}
```